**Checking batches from a terminal**

To look at a Workspace's Message Batches from the shell, with an API key in the `ANTHROPIC_API_KEY` environment variable, run curl against `api.anthropic.com` with two headers, one for the version and one for bearer authorization:

```bash
curl https://api.anthropic.com/v1/messages/batches \
    -H 'anthropic-version: 2026-10-21' \
    -H "Authorization: Bearer $ANTHROPIC_API_KEY"
```

This command calls the Claude API's List Message Batches endpoint, `GET /v1/messages/batches`, which appears in the beta API reference.